**Q: My mental model is that a Claude Project holds the background on a piece of work and a Skill holds a method. Does that match how Anthropic draws the line?**

It does. In "Skills explained" (March 5, 2026), Anthropic says Projects give Claude persistent context for a specific body of work, such as a company's codebase, a research initiative or an ongoing client engagement, while Skills teach Claude how to do something. A Project might contain all the background on a product launch; a Skill could teach Claude a team's writing standards or code review process. The guide also offers a practical test: copying the same instructions across multiple Projects is a signal to create a Skill instead.